A real-estate listing assistant attributes its Claude requests to customer profiles. The company is now adding a deployment through a cloud platform, and the developer plans to reuse the attribution logic unchanged on the assumption that it works the same everywhere.

That assumption needs checking. The feature in use is Claude Platform's User Profiles, and it has rules for each cloud platform. They are set out on the `platforms` page, which is linked from the overview at `https://platform.claude.com/docs/en/manage-claude/user-profiles.md`. The developer reads the rules for the new cloud before porting the code.

A neighbouring page answers a different question. `check-eligibility`, linked from the same overview, covers which customers are eligible for zero data retention. Cloud-specific rules belong to `platforms`, and eligibility for zero data retention belongs to `check-eligibility`.